**The fallback text that never appears**

Beatriz is adapting a weather tool for a ski resort's staff. She wrote `props.get("instruction", "No specific instructions provided")`, yet for some alerts the value is still `None`, although her `instructions` field is declared as a string.

The Model Context Protocol (MCP) weather server tutorial, written for the Python MCP SDK (2.4.0 or higher, Python 3.11 or higher), avoids this in its `get_alerts` tool by using `or`. The National Weather Service API sends these fields as explicit nulls rather than omitting them. A `dict.get` default only covers a missing key, so it is skipped when the key is present with a null. `or` supplies the fallback in both cases. Here `props` is one alert's `properties` dictionary and `Alert` is the Pydantic model with five string fields.

```python
Alert(
    event=props.get("event") or "Unknown",
    area=props.get("areaDesc") or "Unknown",
    severity=props.get("severity") or "Unknown",
    description=props.get("description") or "No description available",
    instructions=props.get("instruction") or "No specific instructions provided",
)
```